# Model-dependent overhead in Anthropic-defined tools

A tool definition is text that the model reads, so attaching a tool to a Claude API request raises that request's input token count before any work happens. For several of Anthropic's tools, the size of the increase depends on the model.

The text editor tool, `text_editor_20250728`, splits by model generation. Claude 4.7 and later models, along with Claude Mythos Preview, need 974 additional input tokens for it. Claude 4.6 and earlier models need 745. Both amounts come on top of the request's base tokens. The tool is priced like other tools used with Claude: its usage is billed at the standard input and output token rates of the model that handles the request.

A generation change can therefore move a bill even when the per-token price stays the same. Claude Opus 4.6 and Claude Opus 4.8 both charge $5 per million base input tokens. Across 10,000 uncached requests, the text editor's additional tokens cost $37.25 on Claude Opus 4.6 (7.45 million tokens) and $48.70 on Claude Opus 4.8 (9.74 million).

A toolset is one declaration that brings in several member tools. The two toolsets below split differently, with Claude Sonnet 5 on one side and all other supported models on the other:

| Toolset, default members | Claude Sonnet 5 | Other supported models | Round figure |
| --- | --- | --- | --- |
| `computer_toolset_20260801` (computer use) | about 4,590 | about 4,520 | about 4,500 |
| `browser_toolset_20260801` (browser use) | about 6,670 | about 6,610 | about 6,600 |

Each toolset figure counts input tokens added to a request and covers two things: the member tool definitions and the tool use system prompt, which the API inserts automatically to enable tool use. Adding that prompt to these figures again would count it twice.